Splitting a pull request and increasing a classifier's `time` or `cost` solve the same problem in Claude Approvals, the GitHub check that reports who has yet to approve a pull request. Each of those two values has a maximum, so only one that sits below it can go higher. Use either fix when a classifier has no answer and **Classifier results**, in Claude's comment on the pull request, shows that a run reached its budget.